The roll-forward skill is part of the month-end-closer agent plugin in Anthropic's GitHub repository anthropics/financial-services, stored at `plugins/agent-plugins/month-end-closer/skills/roll-forward/SKILL.md`. It builds a roll-forward schedule for a balance-sheet account. In that schedule, the beginning balance plus activity less reversals equals the ending balance, and every component is tied to the general ledger (GL). The skill's front matter gives its name as:

```
name: roll-forward
```